**Q: Can I strip gas, spam and rolled-up entries out of a TRES sub-transaction query?**

Yes, each has a boolean filter on the TRES Finance GraphQL `subTransaction` query. The tres-rollup-rules skill, which ships in the TRES Finance plugin for Claude Code, lists four of them:

- `excludeRollups: true` drops sub-transactions that are already rolled up.
- `excludeGasFees: true` drops gas and fee sub-transactions.
- `excludeSpam: true` drops spam.
- `internalTransfer: true` returns internal transfers only.

The first three remove something from the results, while the last restricts the results to one kind of activity. Of the four, `excludeRollups: true` is the one the skill has Claude add to every discovery and count query when it looks for new rollup rule candidates.